**I reopened a two-month-old Claude Code session. `/rewind` lists all my checkpoints, so the backups must still exist, right? Why does restoring fail?**

A listed checkpoint doesn't mean its file backups survive. Claude Code deletes a session's `/rewind` backups in its retention sweep, by default about 30 days after the session last saved one. When you resume the session after that point, `/rewind` still shows the checkpoints, but rewinding to one of them can fail with `No files were restored`.

Retrying won't help once the backups are gone, so ask Claude to reverse its edits or restore the files from version control. To keep backups longer in future sessions, raise the `cleanupPeriodDays` setting.